A Slack channel member who wants to edit Claude Tag settings for that channel has to meet two conditions: the person also belongs to the Claude organization, and no admin has limited editing to admins. To get to the settings, the member can post this in the channel:

```
@Claude !configure
```

Claude responds with a link. The footer of any Claude reply in that channel leads to the same place through its **Configure** link. Both routes open the channel's Configure page on claude.ai.